Someone who wants Claude to draw on Intercom data in order to understand customers better can look in the Claude marketplace on claude.com. The entry for that purpose is named Intercom. It promises better customer insights through access to Intercom data, and it is added by selecting "Add to Claude" on the listing page.